When an admin takes an RBAC (role-based access control) custom role away from the principal it was assigned to, the Claude Compliance API activity feed keeps an entry for it. That entry says who lost the role through `principal_id` and `principal_type`, and which role was involved through `role_id`. To find these events in the results of `GET /v1/compliance/activities`, look for the type `rbac_role_unassigned`, or pass that value in the `activity_types[]` query parameter.